**The Purview result says "found" but the list is empty. And when it does have entries, is that all of them?**

In the Compliance API's `purview_sensitivity_labels` value (on `claude_file_text_extracted` activities), type "found" means that the file's Microsoft Purview labels were read. An empty `labels` array means that every place where a file of that type can store a label was read, and the file has no label other than ones marked disabled or removed.

A non-empty array may be incomplete. It holds at most 16 labels, in no particular order, and no two share the same `label_id` and `entra_tenant_id`. Others may exist if part of the file could not be read, the file names more than 16, or an ID in it is not a GUID.